Every 8 minutes, a scheduled job at a commercial greenhouse sends fresh sensor readings to Claude Haiku 5.5 behind a long, unchanging system prompt. Prompt caching, which lets later requests read a stored prefix, is on at the 5-minute duration. Yet the `usage` fields show a cache write on each run and no read.

The gap outlasts the cache entry. On October 20, 2026, Anthropic tested a 10,000-token system prompt with the 5-minute cache, three times each on Claude Fable 5.1, Claude Opus 5.5, Claude Sonnet 5.5, and Claude Haiku 5.5. Without a refresh, the request at 8 minutes read nothing and wrote the prefix again, all 12 times.

The job needs either the 1-hour cache duration or a refresh between runs. In that test, a `max_tokens: 0` request 4 minutes after the write kept the entry readable at 8 minutes.